An option named "Allow access to raw data" must be switched on in Zoom as a prerequisite for a Meeting SDK bot. It is reached from Admin, then Account Settings, then Meeting. The Meeting SDK Bot (Linux) guide, which belongs to the partner-built Zoom plugin for Claude in anthropics/knowledge-work-plugins, calls what this option enables the Raw Data entitlement.